**`setup`, `cloudflared` and `mcp-proxy`: services and images**

`setup`, `cloudflared` and `mcp-proxy` form the tunnel stack in the programmatic-access compose file for MCP tunnels on Claude Platform (research preview). `cloudflared` runs a digest-pinned `cloudflare/cloudflared` image. The remaining two use one identical digest-pinned `mcp-proxy` image, and `setup` differs through its entrypoint, command and profile:

```yaml
setup:
  image: us-docker.pkg.dev/anthropic-public-registry/images/mcp-proxy@sha256:d243d30642d39857a0579e465cb3b9bf3ae7c1141e83143bb6856777a31467a5
  entrypoint: ["/setup"]
  command:
    - init
    - --api-url=https://api.anthropic.com
    - --output=dir:/data
    - --token-version=1
  profiles: ["setup"]
```

This excerpt omits the service's environment, volume and hardening keys.